**The Google Cloud step for email attachments**

Tomás looks after the Google Cloud project at a small publishing house. Editors receive manuscripts by email and want Claude to open them directly. A colleague has already added Google's Gmail MCP server as a `managedMcpServers` entry for Claude Desktop, which the company deploys on third-party inference, and has opened the firewall. Tomás is asked what remains on his side.

He must enable the Gmail API in the organization's Google Cloud project. Claude Desktop reads attachments from `gmail.googleapis.com`, and turning on the Gmail API is one of the requirements for the download. Google's guide to its Workspace servers, at https://developers.google.com/workspace/guides/configure-mcp-servers, describes how to do it.

With the other prerequisites in place, editors on Claude Desktop 19.56994.0 or later can have Claude open and save attachments of up to 12 MB each.